A QuickBooks profit and loss response can show summary values of 0 / 100% even though its rows hold real figures. Anthropic's business-pulse skill, part of the Small Business plugin, attributes this to a defect in the response shape. Its fix is to have Claude read income and expenses from `monthlyBreakdown` or the report rows. The fields Claude must never read are the top-level `grossProfit`, `grossProfitMargin` and `totalExpenses`, and the tool that returns them is `profit_loss_quickbooks_account`.